**`claude_code_session_url` in the routine fire response**

`claude_code_session_url` is a string field returned by the experimental Claude Code routine fire endpoint, `POST /v1/claude_code/routines/{routine_id}/fire`, which starts a run of a routine (a saved prompt, repositories and connectors on Claude Code on the web). The field holds a link to the newly created session on claude.ai, such as `https://claude.ai/code/session_01HJKLMNOPQRSTUVWXYZ`. A person who opens the link in a browser can watch the run, review its changes, or continue the conversation. The endpoint requires a Pro, Max, Ultra, Team, or Enterprise plan with Claude Code on the web enabled.